# Questions and answers about tokens in a self-hosted Agent Proxy setup

These answers concern Claude Code runners and sessions that send their traffic through a self-hosted Agent Proxy, the proxy that runs in your network.

**What is an "Anthropic token"?**
The term names the runner and session tokens that the Anthropic API accepts directly. The proxy keeps them in memory for runners and sessions.

**What do runners and sessions hold by default?**
They hold tokens that work only through an Agent Proxy for their environment. Some tokens also work without the proxy, so the default doesn't describe every token.

**Which credential does Anthropic see in a check?**
A check is the description of a request that the proxy sends to Anthropic before forwarding the request. It carries the session's credential. When that credential is the kind that works only through the proxy, the proxy puts the Anthropic token it keeps for that credential in the check instead.

**Does token redemption reveal anything about the request?**
It can. Token redemption is the proxy's exchange of a runner's or session's token for an Anthropic token. The call to Anthropic can include the request's path, unredacted, though the query string is left off. At the moment a runner registers, the call carries the secret that the runner starts with.

**Does the proxy call Anthropic on its own behalf?**
Yes. It requests tokens with its own key, sends heartbeats, and fetches the certificate authority (CA) certificate for the GitHub relay. Claude Code's download of the proxy belongs to this same path to Anthropic.